**Payments work taught me never to retry a POST blindly. Do I need my own duplicate protection before resending a Managed Agents tool result after a 503?**

Resending the result is safe. In a Claude Managed Agents session with async tools (beta), where the agent keeps working while its tool calls run, a second result has no effect on the call. If your first `user.custom_tool_result` did get through, the repeat changes nothing for that call.

Giving up is what causes trouble, because the call keeps waiting until it has a result. Send the result again whenever the request fails with a network error, a 429 or any 5xx status, including your 503. Repeat only the send: the tool itself should still run just once per call.